Bumping the chart version in an Argo CD setup, or in output rendered with `helm template`, can let chart 3 replace an older MCP tunnel install with nothing to stop it. For that reason the old install's chart is never changed. The rule applies to Claude Enterprise tunnels that can't be upgraded in place and get a brand-new tunnel instead, while the existing one is kept working until then. These tunnels are recognizable by the banner "This is a beta tunnel".